**Why you can't read an embedding number by number**

It is tempting to imagine that one value measures how formal a passage is and another how much it talks about oceans or fruit. Such labels help intuition, yet they are only illustrations. The values do act as scores for qualities of the input, but the model settles what each one stands for during its training, and that meaning isn't directly interpretable by people. This caveat applies to the dimensions of a text embedding, the numerical representation of meaning that the Claude Academy course "Building with the Claude API" uses for semantic search.